The MCP Registry Working Group, responsible for the official Model Context Protocol (MCP) server registry, is led by Radoslav Dimitrov of Stacklok (GitHub @rdimitrov), who became sole Lead on 2026-07-30. The group holds a weekly working session lasting 30 minutes, used for technical discussion, triage, and proposal review. Its Discord channel is `#registry-dev`.